"Commit to keeping it alive" is Part II of the value document exercise in Claude Academy's AI Fluency for K-12 Educators course. It rests on the idea that AI ethics and practice aren't something an educator can "finish." The educator therefore adds to their personal AI value document one concrete step they will take this year to stay thoughtful as AI evolves.